An investigator still needs the content of a flagged message even when Anthropic's beta Safety Cases API refuses it because it was sent with a user profile. Such refusals apply across Claude Platform on AWS and Claude Models on Google Cloud (Anthropic managed), and to access tokens on Claude Platform. Provided the workspace has a Case bucket, the investigator can turn to that bucket and open the message's Transcript file.